**The `Authorization` header for Create Action URL, by platform**

The `Authorization` header on a Create Action URL request (beta user profiles API) holds a bearer token whose origin depends on the platform. On Google Cloud (Anthropic managed), the token is the output of a `gcloud` command. In the direct Claude API example at `api.anthropic.com`, it is the API key.

```bash
# Google Cloud (Anthropic managed)
-H "Authorization: Bearer $(gcloud auth application-default print-access-token)"

# Claude API at api.anthropic.com
-H "Authorization: Bearer $ANTHROPIC_API_KEY"
```